Work submitted to Claude in bulk may be unfinished after a full day, in which case the batch can expire instead of completing. Many batches are done well before then, with request volume, current demand and batch size deciding how soon. An application should allow for both a quick finish and an expiry when it relies on the 24-hour processing window of the Message Batches API.